**Why the input count fell from 187,363 to 16**

Adding `cache_control` to the book's text block in the Claude Cookbook prompt caching tutorial, published August 14, 2024 and run on `claude-sonnet-4-5`, dropped the reported `input_tokens` from 187,363 to 16, although the prompt text was the same. The other 187,347 tokens had been written to the prompt cache, and the Claude API listed them separately in the usage stats. They appeared in their own field, `cache_creation_input_tokens`.